**Q: Our product catalog mixes descriptions, photos and short demo clips. Will either of Voyage AI's multimodal models do?**

The clips decide it: use `voyage-multimodal-3.5`. That model vectorizes interleaved text, images, and videos, meaning it turns mixed content into embedding vectors.

Its predecessor, `voyage-multimodal-3`, handles interleaved text and content-rich images such as screenshots of PDFs, slides, tables, and figures. Video support is what `voyage-multimodal-3.5` includes beyond text and images. Both models have a 32,000-token context length, and both are called with `multimodal_embed()` instead of `embed()`. They come from Voyage AI by MongoDB, an outside provider you can use with a Claude Platform app, because Anthropic has no embedding model.